`allowed_hosts` and `path_prefixes` together decide which of Claude's requests a Bundle credential applies to in the Claude Tag API (beta, Claude Enterprise only). The first lists the hosts that get the credential, and the second lists the paths. A credential that you add through the API applies when a request matches both. The request must also use HTTPS on port 443, but it can use any HTTP method.